# Troubleshooting: errors from the Deny Connector Request endpoint

This entry covers `POST /v1/organizations/connector_requests/{directory_connector_id}/deny` in the Claude API's beta Connectors API, which only Claude Enterprise organizations can use (not Claude Console organizations, and not those with HIPAA readiness enabled). The call denies all members waiting on one directory connector and, with `block` set to `true`, also blocks further requests for it.

Start with `error.details.error_code` in the response body. The endpoint's own codes are:

| Code | HTTP status |
|---|---|
| `connector_request_approved` | 400 |
| `too_many_connector_requests` | 400 |
| `sandbox_egress_restricted` | 403 |
| `block_not_recorded` | 503 |

The general HTTP errors of the Claude API can occur as well.

**The URL looks right but the answer is `404`.** Check for the header `anthropic-beta: ce-connectors-2026-09-16`. Without it, the server responds exactly as if the endpoint did not exist.

**`400` with `connector_request_approved`.** The Connector Request has already been approved and nobody is waiting on it, so there is nothing to deny. If the aim is to keep members from asking for the connector again, set a Connector Request Block.

**`503`.** Denial happens in steps, and each step takes effect on its own, so the call may have stopped partway. Any member it already denied remains denied. Send the same call again to finish.

**`503` with `block_not_recorded`.** This code pins down how far the call got: the members were denied, but the block was not recorded. Repeat the call, with `block` still `true`, to complete it.